A quality lead at an appliance repair hotline wants a review page where supervisors read what agents wrote about each customer interaction and fix mistakes in that text.

Her developer needs the Zoom Contact Center Notes endpoints. The granular scopes reference in the Zoom plugin for Claude, stored in `anthropics/knowledge-work-plugins`, gives an OAuth scope (the permission string an app requests) for each:

| Endpoint | Scope |
|---|---|
| List notes | `contact_center:read:list_notes:admin` |
| List engagement notes | `contact_center:read:list_notes:admin` |
| Get a note | `contact_center:read:note:admin` |
| Update a note | `contact_center:update:note` |

One scope serves both list endpoints, while getting a single note uses the `note` resource. The update entry is the odd one: it is listed as `contact_center:update:note`, with no `:admin` suffix, unlike the other three rows. A developer who builds scope names by pattern would write a string that differs from the listed one.